**What has to exist before the first handler is written?**

A display has to exist. The computer use tool on the Claude API (`computer_toolset_20260801`) is a client toolset, so your application runs every call in an environment you control, and those calls need a screen to capture and act on. Setup begins with a choice between attaching to an existing display and creating a virtual one. The usual approach is X Virtual Framebuffer, known as Xvfb, or something similar.